A security-minded platform engineer wrote a permission rule limiting an agent's file reads to one repository. He assumes text searches and filename searches obey the same boundary, and he wants to be sure before scheduling the job.

The assumption is not safe. Claude Code applies `Read` permission rules to the `Grep` and `Glob` tools only best-effort. The Claude Cookbook scheduled repository reviewer, written with the Claude Agent SDK for Python, therefore adds a `PreToolUse` hook, a callback that can deny a tool call. Its `deny_reads_outside_repo(repo)` function returns a callback that denies calls whose path resolves outside `repo`:

```python
hooks={
    "PreToolUse": [
        HookMatcher(matcher="Read|Grep|Glob", hooks=[deny_reads_outside_repo(repo)])
    ]
},
```

Passed to `ClaudeAgentOptions`, this makes the confinement deterministic for all three tools, without depending on how far `Read` rules cover `Grep` and `Glob`.